A junior associate has the internal write-up on a copyright complaint against a client and considers attaching it to the reply to the platform. The takedown skill in the ip-legal plugin of Anthropic's claude-for-legal repository warns against that. Its respond mode writes a triage memo to `<matter-folder>/takedown/inbound/<slug>/triage.md`, from a template covering the notice, assessment, options, deadlines and immediate actions (legal hold, business impact, matter created in the log, counsel assigned). The memo is marked as attorney-client and/or work-product material, not to be forwarded outside the privilege circle or attached to counter-notice submissions without scrubbing. It is also headed "READ FOR TRIAGE, NOT OPINION", because it is a structured intake scan and not a legal merit opinion. The recommendation carries the tag `[SME VERIFY: counsel to confirm before executing]`.